**Brief instructions and Claude Fable 5**

A prompt can steer a model by naming every unwanted habit, or by stating one principle. Claude Fable 5 has instruction following strong enough that the second approach handles most behaviors. Verbosity and checkpoints are two illustrations.

Left un-steered, Claude Fable 5 may say more than a task calls for, most noticeably at higher settings of effort, the control that trades intelligence against latency and cost. It may lay out alternatives it will not follow or dwell on root causes. A short brevity instruction is as effective as cataloging those patterns. It can begin:

```text
Lead with the outcome. Your first sentence after finishing should answer "what happened" or "what did you find": the thing the user would ask for if they said "just give me the TLDR." Supporting detail and reasoning come after. Being readable and being concise are different things, and readability matters more.
```

The rest of such a prompt explains how to be short. The model should choose what to include, dropping details that would not change the reader's next step. It should not squeeze its prose into fragments, abbreviations, arrow chains, or jargon.

Checkpoints, the moments when a long-running workflow stops for the user, respond to the same treatment. Three categories replace a case-by-case list:

```text
Pause for the user only when the work genuinely requires them: a destructive or irreversible action, a real scope change, or input that only they can provide. If you hit one of these, ask and end the turn, rather than ending on a promise.
```

With this text, Claude Fable 5 is told to ask before an irreversible deletion and to carry on through ordinary steps.